**Can I read stdout directly from a bash code execution result?**

*I assumed every `BashCodeExecutionToolResultBlock` from the Claude API holds a stdout, so my Go code prints `b.Content.Stdout` with no checks. A reviewer flagged it. What's wrong?*

Your reviewer is right. In the Anthropic Go SDK, `b.Content` on that block is a union, meaning it can hold different variants, and one possibility is an error. Confirm that `b.Content.Type` equals `"bash_code_execution_result"` before reading `Stdout`, `ReturnCode` or the generated files. With any other type, read `b.Content.ErrorCode`.

```go
case anthropic.BashCodeExecutionToolResultBlock:
    if b.Content.Type == "bash_code_execution_result" {
        fmt.Println("stdout:", b.Content.Stdout, "exit:", b.Content.ReturnCode)
        for _, output := range b.Content.Content {
            fileIDs = append(fileIDs, output.FileID)
        }
    } else {
        fmt.Println("error:", b.Content.ErrorCode)
    }
```

This case belongs inside a `switch b := block.AsAny().(type)` over `response.Content`.